**`client.Agents` doesn't exist in the C# SDK?**

Trying to port a prototype to .NET. IntelliSense shows no `Agents` or `Sessions` on my Claude client. Are Managed Agents missing from C#?

**Answer.** They're one level down. In the C# SDK, the Claude Managed Agents methods are grouped under `client.Beta`:

- `client.Beta.Agents` for agents
- `client.Beta.Environments` for environments
- `client.Beta.Sessions` for sessions

Creating an agent is therefore `client.Beta.Agents.Create(...)`, and starting a session is `client.Beta.Sessions.Create(...)`. These methods attach their beta header on their own, so there is no header for you to look up or add to the request. For a method you haven't used yet, check the SDK repository instead of guessing its name.